**Finding out what an RBAC Role grants**

To see which permissions a role confers in an organization, call `GET /v1/organizations/rbac_roles/{rbac_role_id}/permissions` in the Claude API; this is List RBAC Role Permissions. Dropping the `/permissions` suffix returns the role itself by ID, through Get RBAC Role. Dropping the ID as well, leaving `GET /v1/organizations/rbac_roles`, gives all of the organization's roles through List RBAC Roles. All three sit in the beta Organization endpoints.